When a request to add a User to an RBAC Group fails, a client has two kinds of error to handle. One kind is the general HTTP errors, which any Claude API method can return. The other kind is the set of specific codes listed for Add RBAC Group Member, the beta endpoint for Claude Enterprise organizations. To read one of those specific codes, look inside the response body at the nested field `error.details.error_code`.